**Q: My code opens `files/_data.jsonl` from a dashboard export, but this archive has `files/_data.partial.jsonl`. How is the file structured, and what does the other name mean?**

In a ZIP of a Claude Data dashboard (`claude_dashboards`) or a Claude Motion film (`claude_motion`) from the Compliance API's Download Code Artifact Content endpoint, the data file has one JSON object per line, and each object has a `type`. A `record` line has `collection`, `key` and `data`. The `end` line comes last and has `whole`.

If records may be missing, the file is named `files/_data.partial.jsonl` and `whole` is `false`, so your code should handle both names. The format of `collection`, `key` and `data` is app-specific and can change without notice, and unknown types and fields should be ignored.